Priya runs legal operations at a mid-sized software company, and her general counsel has asked for a real example of an in-house team automating its repetitive chores without hiring engineers. A fitting example is an article Anthropic published on December 8, 2025, titled "How Anthropic's legal team cut review times from days to hours with Claude." Its subject is Mark Pike, Associate General Counsel and a product lawyer at Anthropic. In it, Pike describes how the legal team uses Claude to build workflows that automate repetitive tasks, such as reviewing marketing content and redlining contracts. The point Priya can take to her general counsel is that, according to the article, these workflows required no coding from the lawyers who built them.